**I thought the Claude apps gateway always needed a `client_secret`. Our Microsoft Entra app uses certificate credentials, so do I just leave a secret in there as well?**

No, remove it. For an identity provider that authenticates OAuth clients with a certificate instead of a client secret, as Microsoft Entra does with certificate credentials, set this in `gateway.yaml`:

```yaml
oidc:
  token_endpoint_auth_method: private_key_jwt
```

With `private_key_jwt` selected, `client_secret` must be absent: the Claude apps gateway refuses to start when both are set. The gateway takes its private key and certificate from a `client_assertion` block in the same `oidc` section, holding `private_key_pem` and `certificate_pem`. Certificate client authentication requires Claude Code v2.1.284 or later on the gateway server.